`mode` is an access setting on each `allowedWorkspaceFolders` entry in third-party (3P) deployments of Claude Desktop, added in v1.26832.0 (2026-08-06). The value `ro` lets Claude read and search a folder without changing it. In Cowork, writes are blocked and Claude is directed to put modified copies in the session outputs folder. At release, `ro` in the Code tab covered Claude's file tools only; Bash in the Code tab and SSH sessions did not yet enforce it. Entries without `mode` stay read-write, so existing configurations were unchanged.